# Case study: an Argo CD cluster that can't reach api.anthropic.com

A team on Claude Enterprise wants to deploy the MCP tunnel stack with Argo CD. Its firewall allows DNS and outbound TCP 443 to the hostnames that the tunnel requires, but the deployment can't have access to `api.anthropic.com`. The organization has an IP allowlist, so an Owner has added the deployment's egress address. The network has no forward proxy; with one, that setup would come before the install.

The open question is certificates. The stack's proxy, `mcp-proxy`, needs a server certificate from a certificate authority (CA) that the tunnel trusts. There are three options, and the rule is to take the first that fits.

1. **Your own server certificate** applies when the CA key must stay out of the deployment. The team would create a dedicated CA, then issue and renew the certificate. It has no such constraint, so it moves on.
2. **Your own CA** applies when the deployment can't have a setup token or access to `api.anthropic.com`. This matches. The team creates the CA and accepts that its key is in the deployment.
3. **Setup token** is for cases where neither of the others fits. The stack's setup component creates the CA and certificate and adds the CA with an Owner's setup token through the tunnel certificate API (in beta). The CA key is in the deployment here too.

Two later changes could affect the choice. Sharing one CA across several clusters requires option 1 or 2, so the team is covered. Switching to `kubectl apply` or Kustomize would force a move to option 1, the only one that those tools support.